A data engineer joins event records into a table that shows what each person agreed to move. Some rows have no project, and a few point to a migration whose start she cannot find. She suspects her pipeline is dropping data.

Both gaps are expected in the Compliance API activity `design_project_statement_accepted`, returned by `GET /v1/compliance/activities` when a member at a HIPAA organization chooses to move Claude Design projects to claude.ai artifacts after seeing a statement about the move.

`design_project_id` (for example "design_proj_01HX...") is present only when the member moved one project, and is absent otherwise. `design_systems_migration_id` (for example "dsmg_01HX...") names the migration the member started or joined, using the value from that migration's `design_systems_migration_started` activity. A migration that never began has no such activity, so her join must tolerate an ID with no matching start record.